Claude Opus 4.7 received three thinking effort recommendations for computer use in Anthropic's May 13, 2026 article "Best practices for computer and browser use with Claude." High was the recommended default for most use cases. Max was for highly challenging one-shot tasks that need to be right on the first attempt. Low was for high-throughput or cost-sensitive work, because it uses fewer tokens while delivering quality between Claude Opus 4.6's high and max effort settings.